**Q: I copied a Claude file-delete command that uses `Authorization: Bearer` with my Anthropic key, but we're on Microsoft Foundry. What should I change?**

Change the host and the authentication header. On Microsoft Foundry, the Delete File request (listed in the Claude API's beta reference) sends your Foundry key in a header named `api-key`:

```bash
curl https://$ANTHROPIC_FOUNDRY_RESOURCE.services.ai.azure.com/anthropic/v1/files/$FILE_ID \
    -X DELETE \
    -H 'anthropic-version: 2026-10-21' \
    -H "api-key: $ANTHROPIC_FOUNDRY_API_KEY"
```

Your Foundry resource, held in `ANTHROPIC_FOUNDRY_RESOURCE`, forms the start of the hostname, and the path gains an `/anthropic` prefix before `/v1/files/$FILE_ID`. The `api-key` value is the key from `ANTHROPIC_FOUNDRY_API_KEY` with no `Bearer` prefix.